The Claude Ultra plan may be subject to additional usage limits beyond its standard weekly ones. Anthropic can limit usage in other ways at its discretion, for example with weekly and monthly caps or with limits on model and feature usage. These measures serve to manage capacity and ensure fair access for all users. Anthropic doesn't guarantee uninterrupted service on the Ultra plan.